To decide what to do after an unsuccessful Enterprise Frontier Safeguards (EFS, in beta) application, a company checks one thing on the application's page in Anthropic's Verification Portal: whether it states when a new application is possible. With **Not eligible yet** showing and no such time given, **Contact support** is the way forward. With a time given, the company holds off until that moment arrives and then uses **Apply again**.